**Q: Why does the claude-for-msft-365-install plugin care so much about which characters go into its PowerShell files? An em dash seems harmless to me.**

The plugin's `.ps1` files must be pure ASCII, and `scripts/check.py` enforces that rule. As the plugin's `verify` skill explains, Windows PowerShell 5.1 reads a `.ps1` file that has no BOM (byte order mark) as ANSI. An em dash then decodes to mojibake, garbled text from a wrong encoding, that contains a `"` character. That stray quote terminates a string and breaks the parse.

This has already happened once: `clear-addin-cache.ps1` shipped broken in this way, and no macOS check caught it.